Resumable Messages are a beta feature of the Claude API that let Claude continue the same reasoning in another request. They are relevant to thinking, the work Claude does before it answers, because thinking counts toward `max_tokens`. When long thinking uses all of that limit before the answer begins, a further request can carry the reasoning on.